**I'm new to this. Does Claude Code's HIPAA mod only kick in if the session already knows about HIPAA at launch, or can it show up partway through?**

It can arrive partway through. Claude Code's built-in `hipaa-default` mod, a plugin that holds the calls of mods and settings hooks to what an administrator blocked or denied, unless the code is the organization's own, is seated once the session knows its organization is under HIPAA. That knowledge can be there from the start of the session, and then the mod is in place from the start. If the session learns it later, the mod takes its seat from the moment the session learns so. In either case it sits first in the `prepend` tier.